On Amazon EKS, an engineer at a used-bookstore network has written his own definition of how agent containers should start and applied it by hand. He wants the Helm chart to use that definition instead of generating another.

Two values settle this in self-hosted Claude Managed Agents. His definition is the `runc` RuntimeClass, the Kubernetes object that selects the runtime and nodes for sandbox pods when nodes can run neither gVisor nor Kata. Once it exists, he adds the following to `cma-values.yaml`, the sandbox values file:

```yaml
runtimeClass:
  name: runc
  create: false
```

`name` identifies the class to use. On Amazon EKS, `create: false` is what stops the chart from creating a class of its own. Installing or upgrading the sandbox chart comes next. On an existing EKS install that step removes the `gvisor` class, so sessions that use it should be finished first.